**`tool_removal`: block shape and reversibility**

`tool_removal` names the tool to withdraw through a reference, even under the `inline-tools-2026-09-15` beta header that lets `tool_addition` accept a full `tool_definition`. The block sits in the `content` of a `role: "system"` message in the Claude Messages API and applies from that point on. Removal can be undone: a later message may define the tool again or re-offer it.

```json
{
  "role": "system",
  "content": [
    {
      "type": "tool_removal",
      "tool": { "type": "tool_reference", "name": "get_weather" }
    }
  ]
}
```